An encyclopedia-style science app has shortlisted Claude Fable 5.2 and Claude Opus 5.6, and its developer can afford extra human review for only a few languages. Which ones fall furthest below English?

Anthropic's zero-shot scores on Global-MMLU, a multilingual benchmark, express each language as a percentage of the same model's English score, using adaptive thinking at `max` effort. Claude Fable 5.2 holds at least 99.2% in every listed language apart from Yoruba, at 98.5%. Claude Opus 5.6 holds at least 99.0% everywhere except Bengali (98.8%), Swahili (98.4%) and Yoruba (97.2%).

Yoruba is the lowest row for both, which makes it the first candidate for review. Because each column is relative to its own model's English score, the numbers do not rank Fable 5.2 against Opus 5.6. Gaps under about 1 percentage point are measurement noise.